If Claude writes `#123` in a Claude Code reply and nothing happens when you click it, that is expected behavior. An issue number on its own is never linked and appears as ordinary text. Claude Code's issue reference links apply solely to mentions that spell out an owner and a repository before the number, which is the two-part `owner/repo#123` form.